For a software consultancy's internal wiki, a developer is filling in a comparison of the ways to reach Claude. One cell is blank: whether Anthropic's arrangement for handling protected health information (PHI) exists on Claude Platform on AWS. He has pencilled in "first-party only?"

The cell should read "available." The arrangement is HIPAA readiness, under which data can be retained with safeguards that protect PHI, and it is offered on Claude Platform on AWS. It comes with requirements documented for that platform under the title "HIPAA readiness on Claude Platform on AWS," which the wiki entry should name.

Two cautions belong beside it. HIPAA readiness covers only eligible features, and a non-eligible feature stays outside it even when the request succeeds, so PHI must not go through one. Amazon Bedrock also needs a separate entry, since there the cloud provider is the data processor.